**A reviewer found a missing edge in our dependency map, and we confirmed it in the code. Following the Claude Code Migration Kit, can I add that line to the map by hand and move on?**

No. The kit's dependency-map prompt treats any confirmed discrepancy as a bug in the script that generates the map, not in the map. The fix goes into the script, and it must handle the pattern rather than only the files that were caught. After that, the whole map is regenerated and sampled again with fresh reviewers and fresh files. A review round counts as clean only when both skeptic reviewers come back empty in both directions, meaning no edges missed and no edges invented.